**Q: Am I right that the performance agents in Anthropic's agentic coding guide would actually make changes, rather than only flag slow spots?**

You have it right. Anthropic's guide "Scaling agentic coding across your organization" (insights as of August 2025) describes performance optimization agents as specialized agents that analyze application performance, identify bottlenecks, and implement optimizations. Implementation is part of the definition.

Some of their work can also be observational or advisory. The guide says these agents can monitor database query performance, suggest indexing strategies, or optimize algorithm implementations based on production metrics. Performance optimization agents are one of the guide's five examples of agents that teams can build on agentic coding platforms like the Claude Code SDK.